`manifest-schema.md` is a reference file in the `build-mcpb` skill of the `mcp-server-dev` plugin, found in the GitHub repository anthropics/claude-plugins-official at `plugins/mcp-server-dev/skills/build-mcpb/references/manifest-schema.md`. It documents version 0.4 of the manifest schema for MCPB, the format that packages a local stdio MCP server together with its runtime. The file was validated against `github.com/anthropics/mcpb/schemas/mcpb-manifest-v0.4.schema.json`, and it covers the top-level fields as well as the `server`, `user_config` and `compatibility` blocks.